Usage climbed sharply after the maker of a greenhouse monitoring app began forwarding each soil probe's calibration result to Claude the moment it came in. With 60 probes in one background job, the app made a separate round trip for nearly every probe.

The cause is how progress updates work for async tool calls on the Claude API. A progress update is a `tool_result` with `"status": "running"`, sent while the call is still working, and each one costs a request plus a response from Claude. The fix is to buffer whatever arrives between requests and send it as a single block:

```json
{
  "type": "tool_result",
  "tool_use_id": "toolu_01",
  "content": "Job 3: still calibrating. Probes 12 to 20 done so far. Probe 17 out of range",
  "status": "running"
}
```

The buffer is cleared after each send, because an update should carry only unsent output apart from the job ID.